The Email Analytics Dashboard, an example in the UI State and Components Specification (a design spec for the anthropics/claude-agent-sdk-demos email agent), tracks email volume and response metrics under the state ID `email_analytics`. The listener `analytics-tracker-listener.ts` updates the state on every email event. The action `filter-analytics.ts` filters by date range, and `export-analytics.ts` exports a report. The TypeScript template defines seven fields:

```typescript
initialState: {
  volumeByDay: {},
  volumeByHour: {},
  volumeBySender: {},
  responseTimeByContact: {},
  avgResponseTime: 0,
  unreadCount: 0,
  totalEmails: 0
}
```